Kwame is drafting an add-on to the Model Context Protocol (MCP) and keeps hitting questions: which side is responsible for what, must SDKs support it out of the box, and how should it ship?

The MCP roadmap of 2026-11-16 plans to address these in "the extension contract," a deliverable of the SDK Working Group together with the Core Maintainers. It would cover:

- the role an extension binds (host, client, server or agent) and what each does when the capability is declared
- what SDKs must support natively
- how extensions are packaged
- capability additions handled as versioned changes to the extension
- auth, treated as an area of its own

The contract is planned work under "Improved SDK Developer Experience," not a firm commitment, so details may change. Kwame can take his questions to the SDK Working Group.